If an organization depends less on its developers for prototyping and testing products ahead of deployment, Anthropic counts that change under cross-team collaboration. A shift in developers' hours, with less time on repetitive tasks and more on thoughtful design work, is what developer satisfaction surveys pick up. Anthropic names both as measures of agentic coding's impact in its guide "Scaling agentic coding across your organization".